**`networkPolicy.egress.mcpServers` in the MCP tunnel Helm chart**

`networkPolicy.egress.mcpServers` is a top-level value in the Helm chart for a Claude Enterprise MCP tunnel. With the chart's egress policy on, a newly routed MCP server has to be added to this list. Its first entry ends the default rule that allows all pods in the release's namespace. If the list is empty when you add a server, add your other servers as well.